**MCP server access in Claude Code**

Claude Code, by default, lets anyone who runs it connect any MCP (Model Context Protocol) server they choose. An organization's administrator can narrow that access. The options range from deploying a fixed, approved set of servers to disabling MCP entirely, and an administrator can also provide servers to every user. These restrictions apply to the servers that Claude Code loads itself, a group that includes the claude.ai connectors it fetches.